An economist at a trade association is writing a briefing with two open questions: how much price growth the market expects in one country, and how much extra borrowers of different kinds pay there at short and long maturities.

Two curve tools on LSEG's LFA MCP Server address these. For the first, `inflation_curve` is searched by country or currency and then calculates inflation breakeven rates and real yields. In the LSEG Financial Analytics Plugin it shares the Interest Rate Curves category, `~~ir-curves`, with the government yield curve tool `interest_rate_curve`. For the second, `credit_curve`, in the category `~~credit-curves`, is searched by country and issuer type, such as Corporate, Sovereign or Agency, and then calculates the credit spread term structure, meaning spreads across maturities. Both tools follow the same sequence: search first, calculate afterwards.